**Should strict rules go in `MEMORY.md` or `CLAUDE.md`?**

*Question:* I put "always run the tests before committing" in `MEMORY.md`, since Claude Code's auto memory treats that file as orders. Is that the right place for a hard rule?

*Answer:* Not since version 2.1.348. On December 15, 2026, that Claude Code release changed auto memory so that `MEMORY.md` is no longer presented to Claude as instructions it must follow exactly. Strict rules belong in `CLAUDE.md`. Move your testing rule there, and look through `MEMORY.md` for any other lines you wrote as firm requirements, because they are affected by the same change and should move to `CLAUDE.md` too.